Clicking **Refresh** on a linked cloud account in the Verification Portal can end without a Claude Platform organization being linked. When that happens, the message on screen decides your next step. “No Claude Platform organization was found for this account” calls for another refresh in a few minutes if you created the organization recently. “The Claude Platform organization on this account is already managed under another Verification Portal profile” calls for signing in as an admin of that organization or contacting Anthropic support.